**Checking a vault's credentials from the shell**

Someone at a terminal who has an Anthropic API key and a vault identifier can list that vault's credentials on the Claude API with one curl command. The key sits in `ANTHROPIC_API_KEY` and is sent after `Authorization: Bearer`, while the identifier sits in `VAULT_ID` and fills the path.

```bash
curl https://api.anthropic.com/v1/vaults/$VAULT_ID/credentials \
    -H 'anthropic-version: 2026-10-21' \
    -H 'anthropic-beta: managed-agents-2026-04-01' \
    -H "Authorization: Bearer $ANTHROPIC_API_KEY"
```

The command sends a GET request to the beta endpoint named List Credentials.